**Q: Any harm in having my MCP tool pass the API's whole response straight back to Claude? More data seems safer than less.**

There is a cost. Everything an MCP tool returns goes into Claude's context, so fields that Claude doesn't need only take up space. Return just the fields the task requires.

Consider a room booking server whose `GET /rooms` endpoint also returns each room's floor and cost center. Its `find_available_rooms` tool leaves those out. When Claude asks for a room for six people at 10 a.m., the result is this:

```json
{"available_rooms": [{"id": 3, "name": "Room 215", "seats": 12}]}
```

The result keeps the ID that the booking tool takes, plus the room's name and seat count.